Claude in Chrome can go beyond spec sheets after it has built a product comparison. As a follow-up, it can scan buyer reviews and summarize the common praise and complaints about a product, for instance the top pick from the table. It can also pull real-world battery tests from reviews, which is useful because manufacturer claims are often optimistic. The browser extension is available to paid plan subscribers.